**Design note: Claude Managed Agents (beta) in a CMEK workspace**

This note sorts the data of an agent built on Claude Managed Agents (beta) by the key that protects it, when the workspace on Claude Platform uses a customer-managed encryption key (CMEK), meaning a key the organization supplies in place of Anthropic's.

*Under the customer's key.* Agent configurations, environments, and webhooks are covered, along with sessions and the events in them. Memory stores (beta) are covered together with their memories and memory versions. Dreams, a research preview feature, are covered as well. The agent's MCP and tool configuration, its message content, and its files and attachments (inline or uploaded through the Files API) also use the customer's key.

*Under Anthropic's key.* Vault credential values are the Managed Agents exception. OAuth tokens, client secrets, and similar values stored as vault credentials are encrypted with Anthropic's key, even in a CMEK workspace. They are write-only: API responses never return them. An agent design should therefore not include a step that reads a stored token back from the API.

*Possibly uncovered.* Memory stores and dreams are named explicitly in the CMEK coverage for Claude Platform despite their beta and research preview status. That status matters for additions to the design, because beta and research preview features that Anthropic doesn't list might not be covered. Before adding such a feature to the agent, check whether it is listed.